**Q: What has to be switched on in a Google Cloud project before it can run Claude Security scans from GitHub Actions?**

Start by choosing the project for the Claude Security Plugin's action on Google Cloud's Agent Platform, knowing that the job's role can call every model and endpoint in it. Enable five `.googleapis.com` APIs: `iam`, `cloudresourcemanager`, `iamcredentials`, `sts` and `aiplatform`. In Model Garden, enable Claude Fable 5.2, Claude Sonnet 5 and Claude Opus 4.8 in the region that you pass as `vertex_region`. Regional endpoints serve only older models. Fable has two prerequisites to complete first: accept Google's Advanced AI Safety Addendum, and enable prompt-response sharing with Anthropic.